After three months away from a research tool he maintains, a physics postdoc named Olu has to pick the work up again. He needs both the notes saved about the project and information about how the code is put together.

The `cognee-recall` component of the Cognee Memory plugin for Claude Code covers both needs. It searches Cognee memory to retrieve relevant context, and that memory has two parts: the permanent knowledge graph, and the code graph of an indexed repository. The code graph part applies to a repository that has been indexed, which is the job of the plugin's `cognee-code` component.

Olu can also narrow the search, because `cognee-recall` can filter by data category: `user`, `project` or `agent`. Filtering on `project` would suit his goal of finding material stored under that category.